An archiving script at an architecture firm saves every plugin build into one folder, yet the folder holds fewer files than the script downloaded. The script uses the file name the server suggests, and later downloads overwrite earlier ones. The cause lies in how the Plugins API (Claude Enterprise organizations only) names archives: the `Content-Disposition` file name on a version download is derived from the plugin's name and is not unique. Build the name yourself from the plugin ID and the version ID. The Python SDK call below needs an Enterprise Admin API key with the `read:plugins` scope:

```python
client = anthropic.Anthropic()

plugin_id = "plugin_01Hq3vX8kZcN2mB7pR4tY9wL"
version_id = "pluginver_01Km7tL4pR9xF5sU2zV3jP6q"

with client.organization.plugins.versions.with_streaming_response.download(
    version_id,
    plugin_id=plugin_id,
) as response:
    response.stream_to_file(f"{plugin_id}_{version_id}.zip")
```